# The break-trace skill in the GL Reconciler plugin

Claude for Financial Services, published in Anthropic's GitHub repository anthropics/financial-services, is a set of reference agents, skills and data connectors for financial-services workflows. One of its named agents is the GL Reconciler, where GL stands for general ledger. Among that plugin's skills is break-trace, defined at `plugins/agent-plugins/gl-reconciler/skills/break-trace/SKILL.md`.

A reconciliation break is an item on which the GL and a subledger disagree. The job of break-trace is to find the root cause of such a break. It follows the audit trail from the break row back to the originating entry on each side, then states what differs and why.

The skill has a defined place in the sequence of work: it is meant to be used after gl-recon has classified a break. It works on a single break row, which carries the key, the GL values, the subledger values, the bucket and the likely cause. From that row it traces the break to source and produces a root-cause statement.

Tracing takes three steps in a fixed order. Claude first pulls the GL side of the break, then pulls the subledger side, and finally diffs the attributes of the two records.

The skill's authority ends at diagnosis. Its instructions close with this sentence: "Only the resolver writes adjustments — this skill diagnoses, it does not post." That limit is consistent with the repository's README, which says that its agents draft work product for review by a qualified professional, do not post to a ledger, and stage every output for human sign-off.